**Are all inference providers equivalent for self-hosted Claude Managed Agents? I assumed that picking one only changes where the calls go.**

They aren't fully interchangeable. On a self-hosted Claude Managed Agents server, some tools and some agent settings depend on the inference provider, which is the service that receives model calls: the Claude API, Amazon Bedrock, Claude Models on Google Cloud (Google managed), Microsoft Foundry, or a model gateway that you run.

Model names do carry over, since the server translates Claude API model IDs for any provider that serves the model. Tool and setting support is a separate matter. Before you choose a value for `inference.provider`, check feature support by inference provider against the tools and settings that your agents use.